# Design note: how far each Claude Tag admin action reaches

Claude Tag, Claude working in Slack, stores data at several levels. A scope holds a workspace's or channel's settings, while a bundle, which supplies access and credentials, belongs to the organization. Admin actions differ in which level they touch.

**Switches change responses only.** Turning Claude Tag off deletes nothing. Claude stops where the setting is off and resumes with its memory, routines, and sessions once it's back on. Owners and Claude Tag admins control **Enable Claude Tag in this workspace**, **Enable Claude Tag in this channel**, and the **Slack** page's **Respond in all channels** (or **Respond in channels**). Owners can also turn off direct messages or **Enable Claude Tag in Slack** for the organization.

**Bundle changes affect access.** An Owner or Claude Tag admin who takes a place off **Where it applies** removes that binding. Deleting the bundle deletes its credentials wherever it applied. Claude continues without that access, with memory, routines, and transcripts intact.

**Scope removal covers one channel.** An Owner's **Remove this scope**, in the **⋯** menu of the channel's page, deletes the sessions and transcripts recorded so far (in-progress threads too), memory, routines, and published artifacts. The Slack channel is unchanged.

**A disconnect covers the workspace.** When an Owner disconnects one, Anthropic deletes its sessions and transcripts, members' direct-message conversations included. It also deletes channel, workspace, and direct-message memory, channel routines and their published artifacts, scopes with their instructions and bundle bindings, and members' account links. On Enterprise Grid, those links stay while the Grid or another of its workspaces remains connected to the organization. Re-pairing the same workspace to the same organization within a few minutes can cancel the deletion.